`organizations` and `group.organization_id` are fields that an Analytics API response adds for a Claude for Government tenant usage key (beta). `group.organization_id` identifies a row's organization, and is `null` when the request doesn't group by it. `organizations` lists every organization that the request covers, even excluded ones and ones with no usage. A shortened entry:

```json
{
  "id": "org_00000000-0000-0000-0000-000000000000",
  "name": "Field Services",
  "deactivated": false,
  "billing_account_id": "proc_00000000-0000-0000-0000-000000000000",
  "billing_account_name": "Operations"
}
```

The two billing fields show the account that the organization uses today. Earlier usage may have been billed to a different one.